Two ways forward exist for a user who wants a board consent on a major action signed the same day. One is the order of draft, outside counsel review, then signatures. The other requires outside counsel already working on the deal: the user names who reviewed and when, and drafting goes ahead with a note stating that outside counsel has the draft. Until the user explicitly picks one, Claude is instructed to halt, draft nothing and withhold any ready-to-sign marking. These instructions come from the written-consent skill in the corporate-legal plugin of Anthropic's anthropics/claude-for-legal repository.